**Worked example: token accounting in one Claude Code session**

This example follows Anthropic's illustrative Claude Code session, in which Claude edits `auth.ts` and `auth.test.ts`. The counts are samples, and real ones vary with CLAUDE.md size, MCP servers and file lengths.

The thing being measured is the context window, which holds all that Claude knows about the session: instructions, files read, Claude's replies, and content the terminal never shows.

1. **Direct reads.** Reading `src/api/auth.ts` in the main conversation costs 2,400 tokens, and `middleware.ts` costs 1,800.
2. **Delegated reads.** For the follow-up prompt, Claude hands the research to a subagent, which works in a separate context window. The subagent spends 9,890 tokens there. The main conversation receives only a summary and a small metadata trailer, and the summary adds 420 tokens.
3. **Before compaction.** The main window stands at 22,225 tokens.
4. **After `/compact`.** The command swaps the conversation for a structured summary, and most startup content reloads automatically.

| Part of the compacted context | Tokens |
| :- | -: |
| Startup content | 7,850 |
| Conversation summary | 1,725 |
| `/commit-push` skill body | 620 |
| Total | 10,195 |

No row in that table holds the contents of files Claude read or edited. On Claude Code v2.1.345 or later, Claude gets the paths of up to five of the most recently modified ones so that it can read them again. A file name shown with the `Referenced file` label after compaction means Claude has that path and not the text.